**`.credentials.json` and Claude Code's sign-in files**

`.credentials.json` is one of the sign-in files of Claude Code, Anthropic's agentic coding tool for the terminal. Two changes in version 2.1.326 covered these files. Claude's file tools were changed to refuse writes to them. The Bash permission check, which decides whether a shell command needs approval, was changed to ask before more commands reach them.